**Q: Can the Claude Desktop app reject a mod's palette? I installed a Claude Code colors mod, it loads, and the Code tab looks unchanged.**

Yes, the app can refuse a theme. To find out, ask Claude to run the mod's `makeColors` call. `makeColors` is the function that builds a theme from a few hex colors. Two results mean the theme needs fixing: the call throws an error, or its `problems` list has an entry that starts `Desktop won't paint this theme`.

For your own mod, have Claude fix the theme. Since you installed this one, send what Claude finds to the mod's author.

Skip this check if you use a third-party provider instead of a Claude account in Claude Desktop v5.11492.5 or earlier, where the Code tab keeps its own colors.